**How to Prepare for a Quarterly Review with Addepar MCP in Claude**

Addepar MCP is the MCP (Model Context Protocol) connector from Addepar that makes a firm's Addepar portfolio data available in Claude. Gathering the data needed to prepare for a quarterly review is one of the uses its Claude marketplace listing names. One way to approach that job follows.

1. **Connect.** Open the Addepar MCP listing on the Claude marketplace, which carries an "Add to Claude" link, and authenticate with your Addepar account. You need no API keys, and there is no manual configuration.

2. **Know what you may see.** The listing describes the connector's access as permission aware, and says this helps limit the information retrieved to what each user is authorized to see.

3. **Ask about the household.** Questions are written in plain language. The connector lets you analyze a household's holdings, its market value, its asset allocation and its performance, so a request could read: "Show this household's holdings and market value, then summarize its asset allocation and performance."

4. **Review transactions.** Transaction review is another listed use. A follow-up might be: "List this household's transactions so I can review them before the meeting."

5. **Look beyond one client if needed.** The connector can also be used to identify trends across clients, which is a separate use from the analysis of a single household.

The wording of these requests is illustrative; the answers are grounded in your firm's Addepar data.